The staff of a hotel group use Claude through a Claude Enterprise (claude.ai) organization. A developer there borrows a friend's administration toolkit, written for a Claude Console organization, and wonders which credential to feed it and which of its commands will be useful.

The toolkit wraps the Admin API, which manages an organization in code. For a Claude Enterprise organization, the credential is an Enterprise Admin API key, and it is created in claude.ai.

Only part of the toolkit carries over. Among the core Admin API resources, three apply to Claude Enterprise: members, invites and organization info (`/v1/organizations/me`). The commands for workspaces, workspace members, API keys, service accounts, federation issuers and federation rules don't apply. Roles differ as well, since Claude Enterprise has its own set, including owners and a primary owner.